`tool_use_id` is the field that ties a `tool_result` block to the tool call it answers, and its value is the `id` of the matching `tool_use` block. With the Anthropic Python SDK, a list comprehension over a thinking-enabled Claude API response passes over `thinking` and `text` blocks and builds one result per call:

```python
tool_results = [
    {
        "type": "tool_result",
        "tool_use_id": block.id,
        "content": "Current temperature: 72°F",
    }
    for block in response.content
    if block.type == "tool_use"
]
```

The list becomes the `content` of a `user` message placed after the unchanged assistant content.